Transcripts from Claude Managed Agents (beta) sessions stay stored until you delete them, and the sessions themselves are stateful resources. Apart from self-hosted Managed Agents running under Legacy ZDR, the product has a status of "Not eligible" for one data handling arrangement. That arrangement is zero data retention, abbreviated ZDR.